The system card for Claude Sonnet 5 documents the safety evaluations of that model. It is hosted on anthropic.com, at https://www.anthropic.com/claude-sonnet-5-system-card, and not under platform.claude.com, where Claude Platform pages such as Pricing and "Model deprecations" live. The card is specific to Claude Sonnet 5 (model ID `claude-sonnet-5` on the Claude API), the legacy Sonnet model released on June 30, 2026.